After unzipping a pile of headers, libraries and DLLs, a freelance C++ programmer wants to know where each piece belongs in his project. The Zoom plugin's Windows Meeting SDK skill, in Anthropic's knowledge-work-plugins repository, gives a layout. The app folder holds an `SDK` directory with `x64` and `x86` subfolders. Each of those contains `bin` for DLL files and dependencies, `h` for header files and `lib` for `sdk.lib`. The app's `.cpp` file, its `.vcxproj` file and `config.json` sit beside `SDK`:

```
your-project/
  YourApp/
    SDK/
      x64/
        bin/
        h/
        lib/
      x86/
        bin/
        h/
        lib/
    YourApp.cpp
    YourApp.vcxproj
    config.json
```

He fills the folders with `xcopy /E /I`, run once for each architecture:

```cmd
xcopy /E /I sdk-package\x64 your-project\YourApp\SDK\x64\
xcopy /E /I sdk-package\x86 your-project\YourApp\SDK\x86\
```